An IT lead routes his staff's Office assistant through the company's own model provider and controls it centrally. While writing an onboarding guide, he assumed that a Claude account would play no part in what the add-in reports.

That assumption is wrong when Claude for M365 is managed from the Enterprise Admin Console. In such a deployment, members sign in with a Claude account. Three kinds of data then carry the identifiers that apply to a Claude account sign-in: feature-flag requests, usage events, and the session records that Sentry keeps, which count sessions and crashes.

His guide should describe those three as tied to the Claude sign-in. Model requests follow a different rule for these members, because their identifiers include no account ID and no email address. The organization's setting that turns off third-party analytics does not apply to these members.